**`client.beta.sessions.events.send` (Claude Managed Agents, Python SDK)**

`client.beta.sessions.events.send` delivers events to a Claude Managed Agents session. The first argument is the session ID, and `events` is a list. A user message is an event of type `user.message` whose `content` is a list of blocks, with text carried in a block of type `text`.

```python
client.beta.sessions.events.send(
    session.id,
    events=[{"type": "user.message", "content": [{"type": "text", "text": prompt}]}],
)
```

`session` is the object returned by `client.beta.sessions.create`, and `prompt` is the string the agent should read, such as a support ticket.